# How to Order the Work When Adding Tool Use to Claude on Amazon Bedrock

Tool use is the exchange in which Claude asks your server for outside data and then answers with it. Building it involves four code components, and the sequence in which you write them differs from the sequence in which they run. The Claude Academy course on Claude with Amazon Bedrock describes the usual practice.

## The order you often build in

1. **Write the tool function.** This is the code your server runs to fetch information, and it is commonly the first thing written.
2. **Create a JSON schema specification.**
3. **Handle the ToolUse and ToolResult parts.** These are the pieces exchanged when Claude requests data and your server returns it.
4. **Include the schema with your request.** The opening message, called the initial request, carries the user's question plus instructions telling Claude how to get extra data.

## The order things run in

| Position at run time | Component |
|---|---|
| First | JSON schema |
| Second | ToolUse part |
| Third | Tool function |
| Fourth | ToolResult part |

## Keeping your place

Compare the list with the table. The tool function is often written first yet executes third. The schema is needed at the very start of the exchange, yet attaching it to the request is the last task on the build list.

That mismatch is the reason tool use tends to look complicated at first. Each step of the logical flow needs its own code, and you jump between those pieces while building. Before you edit a component, locate it in the run-time table so you know what comes before it and what follows.